Two programmers at an orchestra's ticketing office are splitting a job. Their service should stop Claude from working with concert dates that were cancelled. One sketched her own input format, the other his own reply format, and neither knows whether Claude's side will understand them.

Neither format is theirs to design. Inference hooks, available only to Claude Enterprise organizations, send checked content to the organization's AI security server and hold it for a verdict before Claude processes it. The feature defines two schemas for that exchange. The request schema describes what the server receives. The verdict schema describes what it sends back, an allow or a deny.

The work divides along that line: one programmer parses incoming calls to the request schema, and the other produces responses to the verdict schema. **Shadow mode**, with **Enforce verdicts** on, lets them exercise both halves while a deny blocks nothing.